# Design note: a session browser for Claude Managed Agents

This internal tool shows one agent's sessions in Claude Managed Agents (beta), with a Python SDK backend over the paginated `GET /v1/sessions` endpoint.

**Sorting.** Operators want recent sessions on top. The `order` parameter sorts by creation time and defaults to `desc`, newest first, so the main view omits it. An oldest-first view sends `asc` and starts again from the first page with no cursor.

**Navigation.** The `limit` parameter sets the rows per screen. Responses carry two cursors, `next_page` and `prev_page`, and the Next and Back buttons send the matching one as `page`. Back is disabled on the first page, where `prev_page` is `null`. Next is disabled when `next_page` is `null`, which means that no results remain. Python shows both nulls as `None`.

The prototype uses `limit=1` so that a few sessions span several pages:

```python
first_page = client.beta.sessions.list(limit=1, agent_id=agent.id)
second_page = client.beta.sessions.list(
    limit=1, agent_id=agent.id, page=first_page.next_page
)
for listed_session in second_page.data:
    print(f"{listed_session.id}: {listed_session.status}")
```

The table rows come from `.data`. The export job never goes backward, so it iterates over the page object directly.

**Delete button.** Deleting a session permanently removes the files that it produced. The confirmation dialog therefore shows the session's file list and asks the operator to download what is needed first. It also warns that an output written at the end of the last turn can take a few seconds to be listed after the session goes `idle`, so the operator should check that every expected file is present.